Rafael, an outside lawyer, advises several companies on AI governance. He works on one client's vendor agreement in the morning and another's impact assessment after lunch, and he does not want details from the first showing up in the second.

The `ai-governance-legal` plugin in Anthropic's claude-for-legal repository handles this with matter workspaces, managed by one command:

```
/ai-governance-legal:matter-workspace
```

The options are new, list, switch, close and none. The skill creates, lists, switches and closes workspaces, and it isolates each client or matter so that context does not leak across them. Rafael can create a workspace per matter, switch when he changes clients, and close one when the matter ends. The command is for multi-client private practice only, which describes his work.